"Why did my question end up with the chat specialist?" a developer asks Hana, who handles support for her company's tooling. Hana needs a record of how the decision was reached.

In the `zoom-general` routing reference of the partner-built Zoom plugin (anthropics/knowledge-work-plugins), each routing decision is returned as a handoff contract, and its `rationale` field holds that record. The field is an array of strings in three forms: `primary=<skill>`, `signals=<JSON of detected signals>` and `chained=<comma-separated skills>`. Signals are true-or-false flags set by keywords in the prompt, such as `teamChat` or `restApi`. The example router builds the array this way:

```ts
const rationale = [
  `primary=${primarySkill}`,
  `signals=${JSON.stringify(signals)}`,
  `chained=${chainedSkills.join(',') || 'none'}`,
];
```

Hana reads the `signals=` string to see which flags were true, then compares it with the chosen skill. When nothing was chained, the last string reads `chained=none`.